# Planning meeting minutes: an automated release checker built on Claude

**Topic:** which features of Claude's Messages API the QA team needs for an agent that checks each software release.

**Item 1: design mockups.** Designers hand over reference pictures in mixed formats. Priya reported that Claude reads images as well as text in a request, and that the supported media types are `image/jpeg`, `image/png`, `image/gif` and `image/webp`. Some mockups arrive as TIFF, which is not among those four. *Action:* export them as PNG.

**Item 2: the web storefront.** The agent has to open pages, read them and work through the checkout form. The team chose the browser use tool, with which Claude navigates, reads and interacts with webpages. Marek pointed out that the browser is one the developer runs. *Action:* Marek owns running it.

**Item 3: the desktop installer.** The installer is a desktop application and not a webpage. The computer use tool is the match here, since its purpose is controlling desktop computer environments through the Messages API.

**Item 4: filing bugs.** The issue tracker has its own API. Tool use covers this case: it gives Claude tools for calling external services and APIs from within the Messages API. *Action:* Dana drafts the tracker tool.

**Item 5: token consumption.** One release check is an agentic loop of many steps. Task budgets set a token budget across that full loop through `output_config.task_budget`. Dana asked that the minutes record its nature: the budget is advisory, and the team should not describe it to management as a hard cap.